The position of `accumulate()` matters in the Anthropic Rust SDK (beta): it is chained onto `create_stream()` before `.await`. With it in place, the SDK builds the complete message from the Claude API events, and `stream.final_message().await?` returns that message. Reading the events in a loop first is optional.

```rust
let stream = client.messages().create_stream(params).accumulate().await?;
let message = stream.final_message().await?;
println!("{} output tokens", message.usage.output_tokens);
```